**What Anthropic released on November 10, 2026**

Two betas and one general availability release came from Anthropic on November 10, 2026, all of them open to every paid Claude plan. The betas were a shared brainstorming board called Claude Whiteboards and a spreadsheet called Claude Sheets. The product that reached general availability was Claude Dashboards, which took the name Claude Data on that date and added data stories, certified queries, and live sharing.